**How do I know when a task calls for a Claude Cowork plugin?**

Anthropic's Claude Cowork product guide lists three good signals that a plugin, a pre-built toolkit for a role or workflow, fits the task. The first is repetition: you keep re-explaining the same workflow to Claude every session. The second is a task that touches several tools in sequence, for example pulling from a CRM, drafting in Docs, and sending via Slack. The third is that your team has a "right way" of doing the thing and you want Claude to follow it consistently.